**Q: New to html-plan. I want to show a data shape, but my project is plain JavaScript with no types. What do I use?**

Use html-plan's `doc-schema` block, which shows a data shape as text in its own language. For untyped code, the html-plan skill says to write a JSDoc typedef, or an object literal with a comment per key, and set `lang="js"`.

The `lang` attribute is required in every case. It can be `ts`, `sql`, `proto`, `json`, `py`, `graphql`, or whatever language the project states the shape in. `title` names the block, and an `id` lets the reader's edits survive a reload. A SQL opening tag looks like this:

```html
<doc-schema id="table" lang="sql" title="scheduled_messages">
```